**If I keep tweaking my prompt, AI will eventually get any analysis right, won't it?**

Not necessarily. The delegation diligence loop from Claude Academy's Claude 101 course, in which you test AI on an analysis you've already completed, can end in two ways. In one, you validate that the AI produces correct results, and you now have an approach you can confidently use on new data. In the other, you refine several times and still can't match your known results. That second outcome is an answer too: it tells you this is a task you shouldn't delegate to AI.